An advisor may want to view the material behind a citation in an estate brief. Whether that is possible depends on a folder named for the citing system: where one exists, all of its files are read and their guidance on showing a cited source is followed. Where it is absent or silent on the matter, Claude is to state that the item can't be opened from there and repeat the brief's citation and link. The request adds nothing to the brief. Anthropic's estate-and-tax-brief skill (Claude for Financial Advisors plugin) looks for that folder by listing `${CLAUDE_PLUGIN_ROOT}/providers/`.